**Which `subprocess.Popen` arguments actually matter when I launch the shell for Claude's bash tool in Python, beyond the obvious pipes?**

Two options in Anthropic's session example each do a specific job:

```python
self.process = subprocess.Popen(
    ["/usr/bin/env", *unset, "/bin/bash"],  # unset: "-u" plus each credential name
    stdin=subprocess.PIPE,
    stdout=subprocess.PIPE,
    stderr=subprocess.STDOUT,
    start_new_session=True,
    text=True,
)
```

`start_new_session=True` gives the shell a process group of its own, which lets a timeout kill every child the shell spawned. It only makes that cleanup possible; the timeout itself is code you still have to write. `stderr=subprocess.STDOUT` folds error messages into the normal output in the order they happened, so the `tool_result` you return to Claude shows each error at the point where it occurred.